A genealogy site writes ancestor biographies through a tool and is pinned to `claude-sonnet-4-6`. Its developer wants the text to appear while it is being written, and wonders whether that forces a move to a newer model generation.

No move is required. Fine-grained tool streaming on Claude Platform delivers tool input without server-side buffering, and `claude-sonnet-4-6` supports it. The Claude 4-series models that support the feature are:

- `claude-opus-4-8`
- `claude-opus-4-7`
- `claude-opus-4-6`
- `claude-opus-4-5-20251101`
- `claude-sonnet-4-6`
- `claude-haiku-4-5-20251001`

The developer keeps the model, enables streaming on the request, and adds `eager_input_streaming` set to `true` on the biography tool. The trade-off is the loss of server-side JSON validation: fragments may join into partial or invalid JSON, so the parse must be guarded.